Exploring upstream and downstream technical lineage from an AI assistant is a capability of the Collibra plugin, as stated on its Claude marketplace page. Two tools in Collibra's MCP server are named for those directions, `get_lineage_upstream` and `get_lineage_downstream`. Two more complete the set of four lineage tools, namely `get_lineage_entity` and `get_lineage_transformation`.